**Confining Read, Grep and Glob with one hook**

Keeping a review agent's reads inside one repository requires a check that sees each Read, Grep and Glob call, because Claude Code applies Read permission rules to Grep and Glob only best-effort. The Claude Cookbook's scheduled repository reviewer, which uses the Claude Agent SDK for Python, writes that check as a callback returned by `deny_reads_outside_repo(repo)`. One registration reaches all three tools, thanks to a pipe-separated matcher. The callback is attached as a `PreToolUse` hook through `HookMatcher` in `ClaudeAgentOptions`:

```python
options = ClaudeAgentOptions(
    hooks={"PreToolUse": [HookMatcher(matcher="Read|Grep|Glob", hooks=[deny_reads_outside_repo(repo)])]},
)
```